**Taking over worktree creation**

By default, Claude Code relies on git behavior to make a worktree. That happens in three situations: the `--worktree` flag, `isolation: "worktree"`, and background sessions. To substitute your own procedure for the git default, register a hook under `WorktreeCreate`. When a worktree made by such a hook is later being removed, Claude Code fires a second event for it, called `WorktreeRemove`.